**`claude -p` exit status when a skill or command can't build its prompt**

`claude -p` changed its exit status in Claude Code 2.1.346 (December 11, 2026). With text or JSON output, it exits with status 1 when a skill or a custom command can't build its prompt, for example when the shell command that it relies on fails. Earlier versions exited with status 0 in that situation.